On call for a travel booking site, Amara wants to be paged when the process that launches machines for queued Claude Code sessions loses contact with Anthropic. Today she checks a dashboard by eye.

That process is the orchestrator, the optional autoscaler of a Claude Code self-hosted environment, a public beta on Team and Enterprise plans. It starts runners, which execute the sessions, as sessions queue. Its `connected` metric is `1` when the most recent poll succeeded and drops to `0` after any failed poll. The sample Prometheus alert `ClaudeOrchestratorDisconnected` fires at critical severity when the orchestrator cannot reach the Anthropic control plane and the metric stays at `0` for 2 minutes.

```yaml
- alert: ClaudeOrchestratorDisconnected
  expr: claude_code_self_hosted_orchestrator_connected == 0
  for: 2m
  labels: {severity: critical}
  annotations:
    summary: "Orchestrator {{ $labels.pod }} cannot reach the Anthropic control plane"
```

She can tune the sample rule to her SLOs.